**Q: Claude Mythos 5.2, high effort, long tool chains. Need more status notes without lowering effort. Simplest lever?**

Ask for them in the system prompt. The notes are progress updates, the short messages that Claude writes between tool calls, and Claude Mythos 5.2 writes fewer of them at higher effort and in long chains of tool calls. A system prompt request is a documented way to get them under those conditions. For example:

```text
Before your tool calls, write a short note on what you found and what you'll check next.
```

Each tool call still has at most 1 update before it, and Claude can skip any. The feature is in beta: to receive update text with reasoning hidden, use `display: "updates"` with the `thinking-display-updates-2026-08-18` beta.